**Q: I've built plenty of Zaps. I assume that for cost, the filter should sit right after the trigger, ahead of the paid steps. Does Anthropic's Small Business plugin agree?**

It does. A Zap is a standing Zapier automation that runs without Claude, and the build-connector skill's Zapier reference says to place a Filter by Zapier step immediately after the trigger, before any action that costs a task, on the narrowest condition the scope defines. In a Zap, every action step that runs on every record that gets through counts as a task, so steps are counted per event. Filtered-out runs are cheaper than full runs, and most scopes want only a subset, such as open work orders. The reference calls that filter the single biggest lever on the monthly bill.